**Q: Someone told me sessions are "SDK only" and that the `ant` CLI can't touch them. I just wanted to look at one from my terminal while chasing a bug. Am I stuck?**

You aren't. The Anthropic CLI, `ant`, exposes every Claude API resource as a shell subcommand, sessions included, and it calls the same API that the SDKs call. Your colleague probably read the guideline "CLI for the control plane, SDK for the data plane" as a restriction. It only describes where a call normally lives: static resources such as agents and environments are managed from the repo, CI and the terminal, while sessions and events are driven from application code. Neither tool is blocked from the other's resources.